**`cv::COLOR_YUV2BGR_I420` in the Zoom plugin's share capture example**

`cv::COLOR_YUV2BGR_I420` is the OpenCV conversion code that the Zoom plugin's Windows Meeting SDK example, in anthropics/knowledge-work-plugins, passes to `cv::cvtColor` to turn an assembled I420 screen share frame into BGR. The resulting `bgrFrame` is written to an image file with `cv::imwrite`. Frame dimensions come from `GetStreamWidth()` and `GetStreamHeight()` on the raw frame object.

```cpp
int width = data->GetStreamWidth();
int height = data->GetStreamHeight();
// ...Y, U and V planes are copied into yuvFrame...
cv::Mat bgrFrame;
cv::cvtColor(yuvFrame, bgrFrame, cv::COLOR_YUV2BGR_I420);
cv::imwrite(filename, bgrFrame);
```